**The Claude Console API keys page**

The API keys page is the part of the Claude Console where Claude API keys are managed. Its address is platform.claude.com/settings/keys, and you reach it after logging into your Claude Console account. Two tasks are available there when a key may be compromised: deleting the existing key through the three-dot menu next to it, and generating a new one with the "Create key" button.